An operations manager reviewing a prep document notices it says nothing about the firm that holds the client's accounts, and she wonders whether Claude overlooked it. Under the `/pre-meeting` skill in Anthropic's Claude for Financial Advisors plugin, that silence is intended when the custodian, the skill's source 3, isn't connected.

Before pulling data, the skill normally has Claude name the systems whose tools it couldn't find and offer to connect them. The custodian is the exception. When unconnected, it goes unnamed in that pre-pull line, in any list of what Claude searched, and in the prep document itself. It surfaces in one case: when the advisor asks what Claude would need from them, Claude lists the custodian among the optional data sources and says what it would add.